# Code review: a long-document batch in Python

A teammate submitted this Python SDK code, which asks the Message Batches API for two long manuals using extended output, the beta that allows up to 300,000 output tokens in a batch request.

```python
import anthropic
from anthropic.types.beta.message_create_params import MessageCreateParamsNonStreaming
from anthropic.types.beta.messages.batch_create_params import Request

client = anthropic.Anthropic()

message_batch = client.beta.messages.batches.create(
    betas=["output-300k-2026-03-24"],
    requests=[
        Request(
            custom_id="manual",
            params=MessageCreateParamsNonStreaming(
                model="claude-opus-5-6",
                max_tokens=300_000,
                messages=[{"role": "user", "content": f"Write a manual on {topic}."}],
            ),
        )
        for topic in ["caching", "replication"]
    ],
)
```

**Correct as written.** The call goes through `client.beta.messages.batches.create` with the header in `betas`. `MessageCreateParamsNonStreaming` comes from `anthropic.types.beta.message_create_params`, and `Request` from `anthropic.types.beta.messages.batch_create_params`.

**Blocking: the model.** Claude Opus 5.6, like Claude Sonnet 5.6, fails on a request above 128,000 output tokens whether or not the header is sent, and we might not learn of it until the batch ends. Switch to Claude Opus 5.5.

**Blocking: the IDs.** Both requests share `"manual"`, but each `custom_id` in a batch must be unique. Results arrive in no guaranteed order, so this ID is how we pair each manual with its topic. Make it descriptive.

```python
Request(
    custom_id=f"manual-{topic}",
    params=MessageCreateParamsNonStreaming(
        model="claude-opus-5-5",
        max_tokens=300_000,
        messages=[{"role": "user", "content": f"Write a manual on {topic}."}],
    ),
)
```

**On the proposed follow-up.** The author suggested adding `stream` to watch the text arrive. Batches don't support it. The same holds for `speed`, `fallbacks`, `server_timeout_minutes` and `max_tokens: 0`, and async tools are unavailable as well. Nearly everything else from the Messages API, including most beta features, carries over to batches.